**Why Claude Code's Artifact tool refuses network-share files**

The Artifact tool refusal `Not published: that file is on a network share` exists because of what a path lookup does. When a path names a network host, as a Windows `\\server\share` path or a macOS or Linux automount path like `/net/<host>/page.html` does, looking it up contacts that host. On Windows, the contact can send your credentials to the host. Claude Code therefore doesn't publish the file and doesn't read it. A share under a mapped Windows drive passed at launch with `--add-dir` isn't refused.